Connect tokens and setup tokens for Claude Enterprise MCP tunnels both fall under the Claude IP allowlist, provided your organization has one. Anthropic checks the address at two points. One is when setup runs, which is when the `setup` component calls `api.anthropic.com` with a setup token. The other is when a tunnel client (`tunnel-client`) connects. An address that is missing from the list produces a 403 at whichever of those points it is checked.